**"From gateway" entries in the Claude Code `/model` picker**

An entry labeled "From gateway" in the `/model` picker is a discovered model for which the gateway gave no `description`. Starting with Claude Code 2.1.257 on September 1, 2026, a gateway could provide that text and have it shown. Setting `CLAUDE_CODE_DISABLE_NONESSENTIAL_TRAFFIC` also stopped blocking the lookup in that release, because the only party queried is the user's own gateway. The feature is gateway model discovery, enabled with `CLAUDE_CODE_ENABLE_GATEWAY_MODEL_DISCOVERY=1`.